Claude Opus 5.6 and Claude Sonnet 5.6 match on three settings: `medium` default effort on the Claude API, an October 2026 reliable knowledge cutoff and always-on adaptive thinking, in which the model decides how much to think. Claude Fable 5.2 also has adaptive thinking always on, but its default effort is `high` and its cutoff is June 2026. Claude Haiku 5.5 combines a `medium` default with a June 2026 cutoff, and its thinking is listed as adaptive without being always on.